**Carbone Skill for Claude: just basic tags, so no barcodes or signatures?**

No, the coverage goes further than that. The Carbone Skill, the official Claude plugin for the Carbone templating language, includes barcodes and digital signatures among its advanced features, together with dynamic images. It also covers four other parts of the language beyond simple tags: loops, conditions, formatters and aggregators. Basic syntax such as data tags (`{d.path}`) is one part of the reference, so a question about putting a barcode or a dynamic image in a Carbone template falls within the skill's listed scope.